Right after uploading a pricing plugin, a camping-gear retailer's pipeline tries to switch staff to the new release. Sometimes it fails and works shortly afterward. Other times it keeps failing.

These are two different Plugins API errors in a Claude Enterprise organization, both tied to the version's content scan. Read `error.details.error_code` to separate them.

`scan_pending` arrives with status `409`. The version's `content_scan` reads `processing`, so the condition is temporary and the request should be retried once the scan finishes.

`scan_failed` arrives with status `400`. The scan blocks the version, so it cannot be served to members. One way forward is to choose another version as the served one through `POST /v1/organizations/plugins/{plugin_id}`.

The pipeline should wait and retry on the first code, and stop and report on the second.